**Right after we log someone in during connector sign-up with Claude, the saved request from Claude is gone. What happened?**

See whether your authorization server resets the session at login. In the beta connector sign-up flow, you save Claude's authorization request in the browser session when it arrives. If logging the person in replaces that session, you have to carry the saved request over to the new one.

The request is still needed after login. Your permission screen displays the client's name and the host of its `redirect_uri`, and the final redirect goes to that `redirect_uri` with your authorization code and Claude's `state`.